Returning to the page of results just viewed needed no separate parameter in the Claude Managed Agents session list. After June 30, 2026, a client took a cursor from the `GET /v1/sessions` response and sent it as `page` on the following call, and the API returned the earlier page. For example, a reviewer on the third page of sessions could go back to the second this way. The cursor for that direction, returned next to `next_page`, was `prev_page`.